Claude wrote an analysis script from a column description, and a biostatistics student ran it on her real patient file. It crashed, and her first impulse is to copy the whole error into the chat. The Claude Academy course AI Fluency for Scientists (beta) addresses this moment with two instructions. Code that Claude wrote for sensitive data should be run outside Claude, on her own computer, which she did. Errors and results should then be checked for patient or other restricted data before they are pasted back into Claude. She therefore reads the error message line by line before copying any of it. The same check applies once the script works and she wants to discuss its results with Claude.